A private equity associate inherits a large workbook from a colleague who has left. He suspects broken formulas, one sheet of imported data is a mess, and he has built no reusable routines of his own.

He can begin with the starter skills that Anthropic shipped preloaded for Claude for Excel. A skill is a complete workflow turned into a one-click action. Anthropic says the Excel set covers the workflows that come up most often in financial analysis:

- Auditing a model for formula errors and balance-sheet integrity
- Building and populating LBO (leveraged buyout), DCF (discounted cash flow), and 3-statement model templates
- Running comparable company analyses
- Cleaning messy spreadsheet data in a range, the active sheet, or a whole file

The audit skill fits his formula worry. For the imported data, the cleaning skill can be applied to the active sheet alone.